**Q: If a Claude Tag token has a valid Anthropic signature, the right issuer and audience, and hasn't expired, it must be ours. Can we skip looking at the subject?**

No, that assumption is unsafe. In Federated agent access, every Claude Tag organization's tokens come from the same issuer, and every organization's AWS tokens share the same audience. Signature, issuer, audience, and expiry can therefore all pass for a token that belongs to a different organization. The subject is the value that names your organization, so all four connection types (gateway, AWS role, Google Cloud identity, and authorization server) require a subject check. Have your cloud or gateway administrator configure the system to confirm that each token's subject belongs to your organization.